**Briefing: Claude Code 2.1.336 for Enterprise Admin Console organizations**

Claude Code is Anthropic's agentic coding tool for the terminal and IDE. An organization can be managed in Anthropic's Enterprise Admin Console, and Claude Code applies settings from that organization. Version 2.1.336 changed that arrangement in four areas.

*What is applied.* Hooks and a status line joined the settings that Claude Code applies from the organization. This includes hooks that were already saved in the console, so an admin should expect those hooks to be applied as well as any new ones.

*Where requests go.* Connections to Amazon Bedrock, Mantle, Google Cloud's Agent Platform and Microsoft Foundry gained support for a base URL in these organizations. For Amazon Bedrock connections in AWS GovCloud that have no base URL, Claude Code changed to using the FIPS endpoints.

*Who sees the base URL.* Managed hooks, managed MCP servers and credential helpers no longer get an `ANTHROPIC_BASE_URL` that the organization sets. Users can inspect the connection in `/status`, which gained rows showing the AWS profile the organization chose and how its sign-in relates to the user's own `ANTHROPIC_BASE_URL`.

*How sign-in is governed.* The release added a managed setting named `allowedAdminConsoleOrgUUIDs`. It applies an Enterprise Admin Console organization's settings after sign-in. It differs from `forceLoginOrgUUID` on one stated point: `allowedAdminConsoleOrgUUIDs` still allows API keys and tokens.